# Worked Example: A Tearsheet for a Client Meeting

A member of a commercial team has the S&P Global Plugin installed in Claude Cowork and holds an S&P Global LLM-ready API subscription, which the plugin's Tearsheets skill requires. She is preparing for a client meeting and wants a tearsheet, a short formatted document about one company.

**Step 1: choose the audience.** The Tearsheets skill supports four audience types, each optimized for a different use.

- Equity Research gives buy-side and sell-side analysts an investment thesis snapshot.
- Investment Banking / M&A profiles the company in a transaction context.
- Corporate Development gives internal strategic teams an acquisition target profile.
- Sales / Business Development prepares commercial teams for client meetings.

The fourth type matches her task.

**Step 2: make the request.** She types the example prompt from the plugin's README:

```
Generate a business development tearsheet for Palantir.
```

No command is needed, because installed skills activate automatically when they are relevant to a natural-language request. To invoke the skill explicitly, she could type / in the chat and see the available commands.

**Step 3: receive the document.** The skill generates a Word document of one to two pages, populated with live data from S&P Capital IQ.

**Step 4: verify it.** She checks the contents, since the README says generated outputs and data are not guaranteed to be correct.

**Step 5: adapt the defaults.** If her firm has its own templates, terminology or workflows, she can click Customize while viewing the installed plugin.